The file `claude-lock.json` holds the IDs of Claude Managed Agents resources once `ant apply`, the `ant` CLI command for managing resources as code, has run. Entries sit under `resources`. Each is named after the file it came from, for example `./agents/summarizer.md`, and each has an `id`. Agent and environment IDs read from here are the values to pass to `ant beta:sessions create` through `--agent` and `--environment-id`.